Getting all of a Claude organization's or workspace's rate limit entries in a single response takes no paging options at all. Both list endpoints of the Rate Limits API send back every remaining entry, and a `next_page` field equal to `null`, when the caller doesn't specify a page size. A caller who wants smaller responses picks a size between 1 and 1,000 and passes it as the optional `limit` query parameter. The other optional paging parameter on these endpoints is `page`.